**Q: I work in marketing. I thought the Adobe link with Claude Design was only for finishing graphics in Adobe Express. Is that all it covers?**

Adobe described more than that. Its statement does cover Adobe Express: users can start concepts in Claude and use the Adobe for creativity connector to take social posts, presentations, flyers and more from draft to done there. Adobe also said marketers can turn an idea from Claude Design into a personalized, on-brand website or email campaign with Adobe Experience Manager and Adobe Journey Optimizer. According to Adobe, such a website or campaign is ready to deliver to customers "in just a few clicks."